Web Search in Claude helps when a handwritten recipe has missing or damaged ingredients or steps. The user enables Web Search and tells Claude to look online, for example: "The ingredient list is water-damaged. Search the web for traditional recipes and intelligently fill gaps based on what's visible and authentic preparation methods." One exception applies: the new Claude experience has no web search toggle, and there Claude searches the web when it helps.